A real estate search chatbot works like this: the buyer asks for homes, Claude reasons, calls a listings tool and summarizes the matches. The developer, whose setup has thinking enabled without interleaved thinking, saw no reasoning in the summary step and wonders whether Claude will reason again when the buyer writes, "Which of these has the shortest commute?"

It will. In the Claude API, a tool use cycle runs from Claude's tool request through the returned result and the reply to it. The buyer's follow-up is a new `user` turn outside that cycle, so Claude generates a fresh thinking block, the part of its output that holds reasoning, and carries on from there.

The developer simply appends the follow-up as the next `user` turn after the earlier inputs and output. The new thinking block counts toward the context window, so the conversation needs room for it.